The people-report skill in the human-resources plugin of Anthropic's knowledge-work-plugins repository lists four retention metrics. The first is the overall attrition rate, which counts voluntary and involuntary departures together. The others are the regrettable attrition rate, average tenure and flight risk indicators. Retention is one of the skill's four key metric categories, alongside diversity, engagement and productivity.